`Anthropic\Client` is the client class of the Anthropic PHP SDK, instantiated with `new Client()` and no arguments. Its `messages->create` method calls Claude's Messages API and is given named arguments: `model`, `maxTokens` in camelCase, and `messages`, an array of arrays with `role` and `content` keys. The constant for `claude-opus-5-6` comes from `Anthropic\Messages\Model`.

```php
use Anthropic\Client;
use Anthropic\Messages\Model;

$client = new Client();

$message = $client->messages->create(
    model: Model::CLAUDE_OPUS_5_6,
    maxTokens: 1000,
    messages: [
        ['role' => 'user', 'content' => 'Explain how a sourdough starter works.'],
    ],
);
```